Holding a Claude Messages API request to one particular release of an Agent Skill (a folder of instructions, scripts, and resources for Claude) means adding `version` to that Skill's entry in `container.skills`. Leaving the field off is allowed. The other two fields cannot be dropped, because each entry has to state its `type` and its `skill_id`. This Python SDK entry for a custom, developer-uploaded Skill shows all three, with placeholder-style IDs:

```python
{
    "type": "custom",
    "skill_id": "skill_01AbCdEfGhIjKlMnOpQrStUv",
    "version": "skver_01AbCdEfGhIjKlMnOpQrStUv",
}
```